**Who is allowed to get the `ema_issuer:manage` scope from my connector's authorization server?**

That scope belongs to express admin setup in Claude's Enterprise Managed Auth (auto-connect, on Team and Enterprise plans), where Claude obtains a token to register a trusted issuer for a customer workspace. Claude's request includes values like these:

```http
client_id=your-registered-client-id
redirect_uri=https://claude.ai/api/mcp/auth_callback
scope=ema_issuer:manage
```

Your server must refuse the scope in three situations: the person approving isn't an administrator of the workspace, the request is for another client, or the redirect URI doesn't match in full. A partial match on the redirect URI is therefore a refusal. Verify each of the three before launch. The scope must also be refused in an ordinary sign-in.